**Sample team policy: approving requests to run Claude without thinking**

*Scope.* This policy covers services that call Claude Platform and want to turn off thinking, so that Claude answers with no reasoning first.

*Default position.* Thinking stays on, and teams that need faster or cheaper responses lower the effort setting. Lower effort leaves Claude able to think about an occasional hard request, and it avoids relying on a switch that many models don't offer.

*Grounds for approval.* A reviewer accepts either of two reasons:

1. **Measured latency.** The task is short, and timing data shows that it remains too slow at `low` effort.
2. **Existing validation.** The code was built and tested with no thinking. This approval is temporary and lasts until the code can be tested again.

*Cost to record.* The request states how many steps the task has. The time and token savings come on short, routine work, and tasks with several steps lose quality.

*Out of scope.* Managed Agents can't be approved, since thinking is always on there and only the Messages API can turn it off. Agent owners lower effort on the agent's model.

*Eligible models.* The feature is stable, and it is supported on Claude Haiku 5.5, `claude-haiku-4-5-20251001`, Claude Sonnet 5.5, Sonnet 5, Sonnet 4.6, Claude Opus 5, Opus 4.8, Opus 4.7, Opus 4.6 and `claude-opus-4-5-20251101`. Several models allow it only at `high` effort or lower.

*Data retention.* The feature is eligible for zero data retention (ZDR), subject to the restrictions on Covered Models.